**Several organizations, one pool of credit**

Two or more organizations in a Claude for Government tenant can draw on the same dollar balance of credit. No single organization, however, splits its link across multiple pools; it has exactly one. For example, three organizations might all share one pool, and each of the three would be linked to that pool alone. The shared pool is the billing account, which Anthropic sets up for the tenant.